**Choosing where Claude Tag sessions run**

Claude's sessions for a Slack channel can run on a self-hosted runner pool (identifier prefix `ccpool_`) or in an environment (identifier prefix `env_`). Both must belong to the organization. The pool has to be one that every member may use, and the environment has to be active. Either identifier, at 1 to 64 characters, goes in the same Claude Tag setting, which null clears. In the Claude API's beta Set Up Slack Channel request that setting is `environment_id`, shown here with a placeholder.

```json
{
  "slack": {"channel_id": "C0456EFGH", "workspace_id": "T0123ABCD"},
  "settings": {"environment_id": "ccpool_..."}
}
```